Halfway through writing her own shell, file-reading and search tools for a coding agent, a developer on a Node.js team asks whether ready-made versions exist.

They do, in the Anthropic TypeScript SDK's Node-only module `@anthropic-ai/sdk/tools/agent-toolset/node`. The beta function `betaAgentToolset20260401(ctx)` returns the standard `agent_toolset_20260401` set: `bash`, `read`, `write`, `edit`, `glob` and `grep`. Each one is a `BetaRunnableTool` object, the same shape that `client.beta.messages.toolRunner` accepts. In a self-hosted worker for managed-agents sessions, `ctx` is the session context passed to the `tools` factory:

```ts
import { betaAgentToolset20260401 } from '@anthropic-ai/sdk/tools/agent-toolset/node';

const worker = client.beta.environments.work.worker({
  environmentId: process.env.ANTHROPIC_ENVIRONMENT_ID!,
  environmentKey: process.env.ANTHROPIC_ENVIRONMENT_KEY!,
  workdir: '/workspace',
  tools: (ctx) => betaAgentToolset20260401(ctx),
});
```

The toolset executes shell and file operations directly on the host. She should run it inside a container or another isolation boundary that she controls.